# Measuring how many documents staff forgot to classify

A solar installer wants a weekly percentage of uploads that lack a classification. The first chart looks terrible, because roof photos and text notes all count as misses.

The data comes from Inference hooks file frames (Claude Enterprise only; file checks are in beta), whose `sensitivity_labels.type` separates the two cases. `found` with an empty `labels` list means Anthropic found no Microsoft Purview label. `not_applicable` means Anthropic doesn't read labels from that kind of file, such as an image or a text file, so those uploads belong outside the percentage.

```python
result = frame["file"]["sensitivity_labels"]
if result["type"] == "found":
    examined += 1
    if not result["labels"]:
        unlabeled += 1
```

When the Python report later breaks results down by label, it should loop over the whole list. A `found` list holds up to 16 labels, in no set order.